**Q: I'm poking at how Claude Code channels work internally. When I send something from the fakechat page, does the model see the same line that my terminal prints?**

The two views differ. Fakechat is the localhost demo for channels, the research preview feature that pushes events into a running Claude Code session. Your terminal renders a message as an inbound channel line:

```text
← fakechat · web: what's in my working directory?
```

The model receives it as an event tagged with the plugin's scoped server name:

```text
<channel source="plugin:fakechat:fakechat">
```

Claude reads the event, does the work, and responds by calling fakechat's `reply` tool. Claude Code may ask permission for the first reply, and you should approve it. The answer then appears in the browser chat UI, while the terminal shows the tool call and a confirmation rather than the reply text.